`anthropic::types::beta` and its `sessions` submodule together supply the Anthropic Rust SDK types for creating a Claude Managed Agents (beta) session with a budget. The parent module provides the money types, `BetaCurrency` and `BetaMonetaryAmount`, whose amount is in cents. The submodule provides the budget type, the async tools type and `SessionCreateParams`.

```rust
use anthropic::types::beta::sessions::{
    BetaManagedAgentsBudget, BetaManagedAgentsSessionAsyncToolsParams, SessionCreateParams,
};
use anthropic::types::beta::{BetaCurrency, BetaMonetaryAmount};
```